A developer at a recruiting platform drafts a message to her organization's Owner: "Please archive the old link to the candidate pipeline, and that should kill its tokens too." A colleague reviewing the draft flags the assumption.

Archiving an MCP tunnel in Claude Enterprise doesn't revoke its tokens, so revocation is a separate action that comes first. The corrected message asks the Owner (Owner or Primary Owner) to open the tunnel's page from **Organization settings > Tunnels** in claude.ai and do two things in order:

1. Under **Connect tokens** and **Setup tokens**, select **Revoke** in each token's three-dot menu.
2. Select **Archive** in the three-dot menu at the top of the page.

Her tunnel has two connect tokens and one setup token, so the Owner selects **Revoke** three times before archiving.